Both template compliance statements in the clinical-trial-protocol skill, which Anthropic publishes in its anthropics/healthcare GitHub repository, address changes to the consent form. All such changes will be approved by the Institutional Review Board (IRB). A determination will also be made on whether new consent needs to be obtained from participants who gave their consent using a previously approved consent form.